**The `mcp_server` field in PreToolUse hook input**

`mcp_server` is an object that Claude Code adds to `PreToolUse` hook input when the tool being called is an MCP (Model Context Protocol) tool. It holds the server's `name` and a `source`, which says where the server's definition came from. Values of `source` include `plugin`, `sdk`, and configuration scopes such as `user` and `project`. The field requires Claude Code v2.1.274 or later, and it arrives alongside the usual `tool_name`, `tool_input`, and `tool_use_id`.